# How to prepare SSH hosts for the Claude Desktop 19.39161 releases

Code sessions in Claude Desktop can run on a remote host over SSH. These steps are for administrators who install Claude Code and the SSH helper on those hosts themselves, or who serve them from their own mirror.

**1. Add the required versions before computers update.** Each of these releases changed what a host needed:

| Claude Desktop | Date | Claude Code | SSH helper |
|---|---|---|---|
| v19.39161.1 | 2026-12-17 | 2.1.352 | version beginning with b1ed95ffed62 |
| v19.39161.4 | 2026-12-18 | 2.1.353 | same as v19.39161.1 |
| v19.39161.7 | 2026-12-21 | 2.1.354 | same as v19.39161.1 |

Only v19.39161.1 called for adding both pieces, and until both were in place, updated computers might not start or reach SSH sessions on the host. With the two later releases, sessions might not start until the new Claude Code version was added.

**2. Review each host's SSH methods.** Version 19.39161.1 deprecated older ones. It warned that from January 4, 2027, Claude may not connect to a host that offers only `diffie-hellman-*` key exchanges or that needs a DSA key. It also warned that from February 1, 2027, the app's built-in SSH client, which some Windows computers use, may drop `ecdh-sha2-nistp256` and `curve25519-sha256`.

**3. Tell people what SSH sessions gained.** With v19.39161.1, a person could move an SSH session to another folder with Change folder… or `/cd`, provided that the session has no worktree. People could also answer questions that MCP servers ask them. WSL sessions received the same two additions, plus Add folder and `/add-dir`.